Picking among variations is hard for a person who cannot tell what "good" looks like. Anthropic's Thariq Shihipar ran into this when he tried to fix muted footage by getting several color grading options from Claude. He changed course and requested a lesson on the subject, aiming to uncover his unknowns, the gaps in his own knowledge. The footage was the Claude Fable launch video, and the account is in "A field guide to Claude Fable 5: Finding your unknowns" (July 6, 2026).